`BetaSystemMessageParam` is the only message class that defines `clear_at` and `output_config` in v2 of the Ruby SDK for the Claude API (API version `2026-10-21`). It is the class for beta system messages and sits under `Anthropic::Beta`. Before v2, calling either method on a user or assistant message returned `nil`. The same call in v2 raises a `NoMethodError`, so call these methods on system messages only.